Because a logistics client standardizes on Amazon's cloud, a consultant is porting a customs-form drafting tool to Amazon Bedrock. His configuration still holds the bare string `claude-opus-5-5`, copied from the version that called the Claude API, and he assumes the name travels unchanged.

On Bedrock, Claude Opus 5.5 goes by a prefixed model ID, and the prefix depends on which of the two Bedrock entries he uses:

```
Amazon Bedrock:                    anthropic.claude-opus-5-5
Amazon Bedrock (bedrock-runtime):  global.anthropic.claude-opus-5-5
```

For Amazon Bedrock he puts `anthropic.` in front of the name. For Amazon Bedrock (bedrock-runtime) the full prefix is `global.anthropic.`. He should not confuse either one with Claude Platform on AWS, a separate platform where the ID for Claude Opus 5.5 is the unprefixed `claude-opus-5-5`, the same as on the Claude API.